**Code review: a support check that treats Microsoft Foundry as one platform**

This Python pull request decides whether our assistant may use on-demand compaction, the beta Messages API feature in which the application sends a `compaction` request and Claude returns a signed summary block instead of a reply.

```python
FOUNDRY_COMPACTION = {
    "Claude Fable 5.2", "Claude Mythos Preview",
    "Claude Opus 5.6", "Claude Opus 5.5", "Claude Sonnet 4.6",
}
```

**Comment 1: split the constant by hosting.** Foundry hosted on Anthropic and Foundry hosted on Azure have different lists, and the Azure one is shorter. It has no Claude Fable or Claude Mythos model, and it leaves out Claude Opus 5.6, Opus 4.7, Opus 4.6 and Sonnet 4.6. Of the five names above, only Claude Opus 5.5 qualifies on Azure hosting.

**Comment 2: remove Claude Mythos Preview.** Neither Foundry hosting lists it, and neither do the two variants of Claude Models on Google Cloud (Anthropic managed and Google managed). The Fable and Mythos versions that those Google Cloud variants and Anthropic-hosted Foundry do support are Fable 5.2, 5.1 and 5, and Mythos 5.2, 5.1 and 5.

**Suggested Azure set.** These are display names for our own lookup, not request values.

```python
FOUNDRY_AZURE_COMPACTION = {
    "Claude Opus 5.5", "Claude Opus 5", "Claude Opus 4.8",
    "Claude Sonnet 5.6", "Claude Sonnet 5.5", "Claude Sonnet 5",
    "Claude Haiku 5.5",
}
```

**Comment 3: passing this check does not enable the feature.** The request with `"compaction": {"type": "summarize"}` must also carry the `compact-2026-09-04` beta header, and so must each later request that contains the signed block. Please add a test that covers the turn after the summary.